**`client_credentials` token lifetime on AKS and the wizard's issuer limit**

`client_credentials` tokens that Microsoft Entra issues to Azure Kubernetes Service (AKS) pods last 60 to 90 minutes by default. When the Claude Console's **Connect workload** wizard creates an Anthropic federation issuer from its **Microsoft Entra** tile, it sets `max_jwt_lifetime_seconds`, the longest token lifetime the issuer accepts, to `7500`. That is a little over 2 hours and covers the default range. Two things can lengthen the tokens beyond it: a tenant token-lifetime policy and Continuous Access Evaluation (CAE).